`bubblewrap` is the jail used by the pull request review crew in claude-quickstarts, a crew of Claude agents that reviews pull requests. Every command an agent runs, and every test the crew's code runs, goes inside it with no network and no key. You install it from your package manager. On a Mac, the crew needs a Linux virtual machine, or a container where bubblewrap can make user namespaces. Docker's default profile blocks those namespaces.